**`ToolResultBlockParam` for computer use calls (Python)**

`ToolResultBlockParam` is the Python type for each answer that you build while processing calls to Claude Platform's `computer_toolset_20260801`. Walk `response.content` in order, pass over blocks that aren't computer `tool_use` blocks, and fill in `type`, `tool_use_id` and `toolset_name`. The `content` value comes from `handle_computer_action`, your own function that runs a member action given its name and input. This excerpt omits error handling, which a full implementation adds so that the first failure halts the remaining actions.

```python
for block in response.content:
    if block.type != "tool_use" or block.toolset_name != "computer":
        continue
    result: ToolResultBlockParam = {
        "type": "tool_result",
        "tool_use_id": block.id,
        "toolset_name": "computer",
    }
    result["content"] = handle_computer_action(block.name, block.input)
```